**I'm in IT admin, not a security analyst. I assume CrowdStrike's Charlotte AI is only meant for SOC people?**

That assumption is mistaken. The Claude Marketplace listing for CrowdStrike Charlotte AI, CrowdStrike's agentic security analyst, names three groups of users: SOC teams, threat hunters and IT admins. Your role is one of them. The listing describes two kinds of work that these teams do with the product. They automate workflows across the security lifecycle, and they orchestrate response actions across their security stack. It doesn't divide those uses by role, so IT admins appear alongside SOC teams and threat hunters as users of the same Claude-powered product.